For her pub-quiz business, Niamh has a Linux program that draws a live scoreboard, and she wants players to see it as shared content in the session. Her first attempt fails to compile because she passed a rotation value along with a single frame buffer.

In the Zoom Video SDK for Linux, shared content is injected through `IZoomVideoSDKShareSource`. The API reference in the Zoom plugin (Anthropic's `knowledge-work-plugins` repository) shows it with its sender:

```cpp
class IZoomVideoSDKShareSource {
public:
    virtual void onShareSendStarted(IZoomVideoSDKShareSender* pSender) = 0;
    virtual void onShareSendStopped() = 0;
};

class IZoomVideoSDKShareSender {
public:
    virtual ZoomVideoSDKErrors sendShareFrame(char* frameBuffer,
                                             int width, int height,
                                             int frameLength) = 0;
    virtual ZoomVideoSDKErrors sendShareFrame(char* yBuffer, char* uBuffer, char* vBuffer,
                                             int width, int height,
                                             int frameLength,
                                             int rotation) = 0;
};
```

`onShareSendStarted` provides the sender, and `onShareSendStopped()` takes no arguments. The single-buffer `sendShareFrame` accepts width, height and `frameLength` but has no rotation parameter. Niamh either drops that argument or uses the overload with separate Y, U and V buffers, which accepts `rotation`.